**Deep learning on single-cell data with Claude**

A scientist who wants Claude's help applying deep learning methods to single-cell data does not have to collect a separate skill for each method. One skill gives Claude comprehensive access to this kind of analysis, built around scvi-tools and the scVerse ecosystem. It works in both Claude.ai and Claude Code, and it is called the scVI-Tools skill bundle.